**Getting a newer Claude Code onto systemd runners**

To move self-hosted runners that run as systemd units on Linux VMs to a newer Claude Code, rebuild their VM image, since Claude Code is installed in it. That same image carries the other parts prepared before first boot for a runner that uses the self-hosted Agent Proxy, a public beta feature: the runner unit, the proxy's CAs, the SSH setting, the `claude` user, the `/workspace` directory, and the egress rule that restricts the runner's traffic, together with the rule's kernel settings and its enabled unit.